A developer who wants an agent on Claude Managed Agents to search MongoDB Atlas data, follow relationships in it as a graph, and keep its authoritative records there does not need a built-in MongoDB integration on the platform. Custom tools and MCP toolsets, both ordinary Managed Agents patterns, are enough for the job. The Python notebook that demonstrates this appeared in the Claude Cookbook on June 22, 2026, under the title "Fraud Review Agent with MongoDB Atlas and Claude Managed Agents".